The `List*` wildcard in a managed IAM policy on Claude Platform on AWS reaches beyond list routes for items such as files or models. It also takes in `ListComplianceActivities`, the action for `GET /v1/compliance/activities`. Every managed policy carrying that wildcard therefore authorizes reading the Activity Feed, the Compliance API's audit log for the whole organization. The route still returns an error until the Compliance API has been set up for that organization.